**Q: I'm new to Anthropic's Small Business plugin. Does it include any sample of how to chase a customer who keeps paying late?**

It does. The invoice-chase skill in the Small Business plugin, found in the anthropics/knowledge-work-plugins GitHub repository, includes a reference example named firm-reminder.md. It shows a payment reminder email written for a made-up customer, Smith LLC, whose USD 450 invoice is 47 days past due and who paid late on 3 of the last 4 invoices. The example scores that customer `repeat-late` and uses a Firm tone. After the email, the file lists the reasons the message works. Its path in the repository is `small-business/skills/invoice-chase/reference/examples/firm-reminder.md`.